# Per-Project Plugin Settings in Claude Code: The `.local.md` File

A Claude Code plugin sometimes needs to behave differently from one project to the next. The plugin-settings skill (version 0.1.0) documents a pattern for this. It is one of seven skills in the plugin-dev toolkit, which Anthropic publishes in the GitHub repository anthropics/claude-plugins-official.

Under the pattern, a plugin keeps its user-configurable settings and its state in a file named `.claude/plugin-name.local.md` in the project root. Because the file belongs to the project, the configuration is per project. Three kinds of plugin component read it: hooks, commands and agents.

The file has two parts. The first is YAML frontmatter, a block of key-value fields enclosed between two `---` lines, and it holds the structured configuration. The second is the markdown body that follows, which holds prompts or additional context. The skill's basic template shows both:

```markdown
---
enabled: true
setting1: value1
setting2: value2
numeric_setting: 42
list_setting: ["item1", "item2"]
---

# Additional Context

This markdown body can contain:
- Task descriptions
- Additional instructions
- Prompts to feed back to Claude
- Documentation or notes
```

Four kinds of value appear in this frontmatter. `enabled` is a boolean, `setting1` and `setting2` are strings, `numeric_setting` is a number, and `list_setting` is a list. The body is ordinary text, and the template names four uses for it: describing tasks, giving extra instructions, holding prompts that are fed back to Claude, and keeping documentation or notes.

The skill describes the file's lifecycle as user-managed. A `.local.md` settings file is not kept in git, and it should be listed in `.gitignore`.